ApolloDocsSearch, also called Docs Search, is one of the three tools in Apollo GraphOS Tools, a hosted MCP server for AI coding agents. It lets an agent run queries across Apollo's documentation and find the guides, examples and best practices relevant to its work. The topics named for it are GraphQL, GraphOS, schema design and deployment.